**Choosing what changes are measured against**

Separating this session's work from older uncommitted changes is the default view in Claude Code's changes pane: the working tree against HEAD, divided at the moment the session began. That moment comes from `$.session.usage()`; resuming preserves the original one, and `/clear` resets it. Two alternatives exist, HEAD with no split and the merge-base with the default branch, and either is named on a line below the header when selected. Each repository's selection is remembered in the store of the `diff` mod, the plugin behind `/diff`.